Once an evaluation file has been written, testing an MCP server against it requires installed dependencies and an API key. The packages come either from a manual install of `anthropic` and `mcp` or from the bundled requirements file, and the key goes in `ANTHROPIC_API_KEY`:

```bash
pip install anthropic mcp
export ANTHROPIC_API_KEY=your_api_key_here
```

In place of the first line, `pip install -r scripts/requirements.txt` does the installation, and `your_api_key_here` is a placeholder. This is the setup for the evaluation harness `scripts/evaluation.py`, which ships with the mcp-builder skill in Anthropic's anthropics/skills repository.